**Render sites in Claude Code mods**

A render site is an extension point in Claude Code's interface where a mod can draw. In a `ui.render` hook, the site being rendered arrives as the value of `e.component`, for example `Pane` or `Spinner`. Support varies from site to site across the Terminal, the Desktop app and the VS Code extension: `Pane` renders on all three, while `Backdrop` renders only on Desktop.